**Q: After `agents.update()` in Claude Managed Agents, is there anywhere the old version can still be hiding for new sessions?**

Yes, in two kinds of pinned reference that the update leaves alone.

The first is your own client code. If it pins a version when creating sessions, change it to the new version.

The second is other agents. Suppose `translator` is listed in the `subagents.predefined_agents` or `workflows.predefined_agents` of an agent called `editor`. That entry stays at its listed version no matter how often you update `translator`. To move it, update `editor` and send the list again, naming either the new version of `translator` or no version.

Updating `editor` gives it a new version too, and sessions already created in Managed Agents (beta) keep the version they started with.